A man who sells handmade leather wallets online is about to launch a sales campaign on Facebook through the QuickDesign CLI. He has not looked up his Meta pixel and wonders whether he can leave it out to save time.

He can, but at a cost. According to the QuickDesign skill's Deploy Meta reference, publishing with the `OUTCOME_SALES` objective and no `--pixel` flag still publishes, but it cripples optimization. A pixel is therefore recommended for that objective, even though it is optional.

Finding and adding one takes a lookup and a flag:

```bash
quickdesign meta pixels --account act_X
quickdesign meta publish … --objective OUTCOME_SALES --pixel 987654 …
```

He runs the first command with his own ad account id, takes the pixel id from the output, and passes it to `quickdesign meta publish` in place of the example value `987654`.